When a user wants Claude to set up a new phone-calling voice agent on the Bolna platform, revise an existing agent's prompts and settings, or remove an agent, three operations handle the job: create, update and delete. Together they form the write tools of the bolna connector on the Claude marketplace, as distinct from its read tools, which list and fetch agents, calls, batches and account information.